**The Claude Code debug log has another mod's name followed by `answered settings.read without next()`. Is that why my own mod's settings hook seems dead?**

It can be, depending on the order the mods run in. If the mod named before `answered settings.read without next()` runs ahead of yours, your `settings.read` hook didn't run when Claude Code logged that line, which explains why the key you return has no effect. Check whether the named mod runs before yours, because the explanation holds only under that condition. If it does, turn that mod off. When you're in an organization that deployed the mod, ask your administrator to turn it off instead.